Whenever an auction site's lot-description service needs a different timeout, its C# code builds a brand-new `AnthropicClient`. On busy sale days that happens constantly, and a reviewer asks whether these variations could share resources with the main client.

They can, through `WithOptions` in the Anthropic C# SDK. The method is available on any client or service, and the modified configuration it produces reuses the same connection and thread pools as the original. A C# `with` expression is a convenient way to construct the changed options:

```csharp
var message = await client
    .WithOptions(options =>
        options with { Timeout = TimeSpan.FromSeconds(42) }
    )
    .Messages.Create(parameters);
```

The service can keep one long-lived `client` and chain `WithOptions` wherever a Claude request, described here by the `MessageCreateParams` object `parameters`, needs other settings. The client or service on which the method is called is not affected.